A product manager has a roadmap meeting on Thursday and wants to recall what interviewees said in the team's recent user research. The studies are stored in Listen Labs, and she already does most of her drafting in Claude.

The Listen Labs plugin connects the two. It is listed in the Claude marketplace under the tagline "Analyze user insights from Listen Labs," and its page has an "Add to Claude" link, which opens in a new tab. With the plugin, four kinds of work can be done directly from Claude: browsing one's Listen Labs studies, pulling response data, reviewing study designs, and surfacing analysis insights. For her meeting, she can look through her studies, check how the relevant one was designed, retrieve its responses, and bring up the analysis insights, all from within Claude.